A developer at a managed care organization has edited the decision table so that his payer's AI review tool can recommend denials, and now he needs the exact wording for the step-by-step instructions.

The Prior Authorization Review Skill in Anthropic's anthropics/healthcare GitHub repository supplies it in `references/rubric.md`. Strict Mode, the optional policy that denies certain requests instead of pending them, uses this text for Step 3 of "How to Apply These Rules":

```
If provider not verified → DENY
If any codes invalid → DENY
If required criteria NOT_MET → DENY (only use PENDING for INSUFFICIENT)
```

The last line separates two ratings that the default Lenient Mode treats alike. Required criteria rated NOT_MET are denied, while criteria rated INSUFFICIENT stay PENDING. A DENY from the skill is a draft, and the payer remains fully responsible for the final decision.